**Limit of 5 gateways in Claude Tag**

The gateway limit in Claude Tag's **Federated agent access** allows an organization to register 5 addresses. Authorization servers use the same allowance: a server's audience address, meaning its **Issuer URL** value or its token endpoint, is registered as a gateway too. That address counts toward the 5 and gets a row in the **Gateways** table marked "Used by a connected authorization server. Manage it from the Authorization servers section." At the limit, the console says "This organization has reached its limit of 5 gateways. Remove one to connect another."